Five minutes is how long a Zoom OAuth authorization code lasts before it expires. Using one after that window returns "Code is expired", while a code that is not valid returns "Invalid authorization code." Generating a new authorization code fixes both problems, according to the Zoom plugin's `oauth-errors.md` reference. The expired case is error 4733 and the invalid case is error 4734.